**Review checklist for the documentation inside a slash command file**

This checklist compares a Claude Code slash command with four templates from documentation-patterns.md, which belongs to the command-development skill of the plugin-dev plugin in Anthropic's claude-plugins-official repository. `$1` and `$2` are the first and second arguments given to the command.

**Usage documentation (embedded examples template)**
- Usage text appears in the command file itself, before the implementation.
- Basic Usage shows a plain invocation, and Advanced Usage shows options and what they add.
- Use Cases are numbered, and each joins an invocation to one explanatory line, as `/feature analyze src/ --compare baseline.json` is joined to "Compare current features against baseline."

**Results up front (example-driven template)**
- A short "What This Does" statement opens the file, and examples come next.
- Examples give Input, Command and Output, and one shows option flags with the result.
- The user's own `$1` and `$2` are processed after the examples.

**Missing files (helpful error messages template)**
- The test `[ ! -f "$1" ]` leads to a message that reports the path.
- COMMON CAUSES lists a typo in the path, a deleted or moved file, and insufficient permissions.
- SUGGESTIONS covers checking the spelling, verifying existence with `ls -la $(dirname "$1")` and checking permissions with `ls -l "$1"`.

**Failed operations (error recovery guidance template)**
- The message warns of possibly partial changes, a possibly inconsistent system state and a possible need for manual intervention.
- Recovery steps keep the template's order:

```markdown
  RECOVERY STEPS:
  1. Check operation logs: cat /tmp/operation.log
  2. Verify system state: /check-state
  3. If needed, rollback: /rollback-operation
  4. Fix underlying issue
  5. Retry operation: /retry-operation
```